**Recommended AI-assisted workflow for Zoom plugin contributions**

The contribution guide of the partner-built Zoom plugin in anthropics/knowledge-work-plugins allows Claude or other AI assistants to help create or improve skills, and it recommends three phases. Research covers the official Zoom documentation, common issues on the developer forum and working code examples. Drafting follows the SKILL.md template, includes practical code examples and documents known limitations and gotchas. Validation cross-checks all information with official Zoom docs, verifies that code examples are syntactically correct and ensures that links are valid.